**`group.actor` for a user in Get Cost By Dimension**

`group.actor` describes the identity that a row's cost is attributed to in Get Cost By Dimension (`GET /v1/organizations/analytics/cost`), a beta Claude API endpoint. For a user, the example response shows an object with five fields: `deleted`, `email_address`, `name`, `type` with the value `"user_actor"`, and `user_id`, which is a tagged ID that begins with `user_`.

```json
"actor": {
  "deleted": false,
  "email_address": "user@example.com",
  "name": "Jane Doe",
  "type": "user_actor",
  "user_id": "user_01WxYzAbCdEfGhJkMnPqRsTu"
}
```